# Decision Guide: Does the Task Fit the PDF Viewer Plugin?

Anthropic's knowledge-work-plugins repository on GitHub contains the PDF Viewer plugin, whose `view-pdf` skill instructs Claude in showing a PDF in a live viewer and marking it up together with the user. Four questions settle whether a request belongs there.

**1. Does the PDF already exist?**
If not, the skill does not apply. PDF creation is one of three things that it declares out of scope, since it operates on existing PDFs only.

**2. Is the goal a summary or extracted text?**
Summarization and text extraction are also out of scope. For these the skill points to the native Read tool. A request such as "Summarize this PDF" goes to Read, while "Highlight the key terms and let me review" suits the viewer.

**3. Does a signature have to be certified?**
Certified digital signatures are the remaining exclusion, because the skill offers image stamping only. Its signing workflow puts a visual image of a signature or initials on the page, and the skill warns that this is neither a certified nor a cryptographic digital signature. The viewer fits when a visible image is all that is wanted.

**4. Is the link an arXiv `/abs/` address?**
That link is usable without changes. arXiv is a supported location, and its `/abs/` URLs convert to the PDF automatically.

| Request | Fits `view-pdf`? |
|---|---|
| Open an arXiv `/abs/` link and annotate the paper | Yes |
| Summarize that same paper | No, use Read |
| Place an initials image on a page | Yes, visual only |
| Apply a cryptographic signature | No |
| Create a new PDF | No |